Someone who wants to learn how AI models work can follow a three-part path on Claude Academy. It opens with introductory questions under "Learning the basics," moves on to what models can and cannot do under "Capabilities and limitations," and ends with tokens and context under "Going deeper." Together these three parts make up the Claude Academy collection called "How AI works."